**Q: Why was the prompt behind my compaction summary larger than the trigger I set?**

The trigger marks when compaction starts; it does not cap the prompt. In Anthropic's October 21, 2026 test on Claude Haiku 5.5, with Messages API compaction at a token threshold, compaction ran at the first request whose whole prompt had reached the trigger, and a new user turn could carry that prompt past it. The summary was then written from that prompt plus 44 tokens. With user turns of 10,000 tokens and a 5,000-token system prompt, the combined size was up to 7,269 tokens over the trigger. A trigger of 90,000 produced a largest prompt of 97,269 tokens. Leave a margin if you need Claude Haiku 5.5 prompts to stay within 100,000 tokens, above which long context prices apply.